**Steps to set the Claude Console color mode**

The Claude Console color mode is changed in three steps, carried out in this order:

1. Log in to your Console account.
2. Open platform.claude.com/settings/general.
3. Find Appearance on that page and select one of System, Light, or Dark.

The selection made in the third step determines which color mode the Console uses.